After a merger, Kenji's company has staff signing in to Claude through more than one identity provider. Failed logins have risen, and as the identity engineer he needs to learn which provider they come through.

The `sso_login_failed` activity in the Claude Compliance API feed (`GET /v1/compliance/activities`) records a failed single sign-on attempt, and its `idp_connection_id` identifies the identity provider connection the sign-in came through. Counting in Python over the fetched `failures`:

```python
from collections import Counter
counts = Counter(a.get("idp_connection_id") for a in failures)
```

The `None` bucket mixes two cases. The field is `null` or absent when the sign-in was not matched to one of the parent organization's identity provider connections, and it is absent on activities recorded before the field was introduced. Kenji should not assign those failures to any provider.